**QuickBooks Profit and Loss fields in the report-builder skill**

The report-builder skill, part of Anthropic's small-business plugin, takes revenue, expenses and net income for QuickBooks users from the Profit and Loss report. It tells Claude to read those figures from the report's rows or from `monthlyBreakdown`. Three fields in the report's summary are never to be used: `totalExpenses`, `grossProfit` and `grossProfitMargin`. According to the skill, these fields report 0 or 100% even when the report holds real rows.